**Q: When the "new task system" showed up in the Claude Agent SDK for TypeScript, was it on automatically, or did you have to switch it on?**

It was opt-in. Version 0.2.19 of the Claude Agent SDK for TypeScript added the `CLAUDE_CODE_ENABLE_TASKS` environment variable, and setting it to `true` opted into the new task system:

```
CLAUDE_CODE_ENABLE_TASKS=true
```

The release notes for 0.2.20 listed the same addition again in identical wording, so you may see either version credited. The variable first appeared in 0.2.19. If you are reading a project from that period and find the variable set to `true`, it was there to turn on the new task system.